**First model migration for me. What do I do before editing files?**

*I've been handed the move from Claude Sonnet 5.5 to Claude Sonnet 5.6 and don't know where to begin.*

Have Claude survey the damage first. Give it this command:

```text
/claude-api list what breaks moving to claude-sonnet-5-6. Don’t edit code.
```

The first sentence asks for a list of what would break, and the second tells Claude to leave your code alone, so you get a preview to review. If your application reaches Claude through a cloud platform, there is one more preliminary step: look up that platform's model ID and setup for Claude Sonnet 5.6. With both done, follow the Claude Sonnet 5.6 migration guide to make the actual code changes.